The code execution container, the sandbox behind the Claude API's code execution tool, comes with Python pre-installed. Claude uses Python there in two steps. It writes the code with the file operations sub-tool, which creates, views, and edits files, and it then runs that code with a Bash command, the tool's capability for shell commands.